**Q: Which model and parameters does the Claude Cookbook use for its reranking request? I've seen Claude 3 Haiku mentioned alongside the results.**

The reranking code in the Claude Cookbook guide "Retrieval augmented generation" (July 2, 2024) calls `claude-haiku-5-5`. Claude 3 Haiku was the generation model in the recorded run behind the published metrics, which is why that name appears next to the results. With the `anthropic` Python library, the request is:

```python
response = client.messages.create(
    model="claude-haiku-5-5",
    max_tokens=1024,
    messages=[{"role": "user", "content": prompt}],
    stop_sequences=["</relevant_indices>"],
)
```

Here `prompt` is a single user message holding the query, the numbered document summaries and the instruction to output indices in `<relevant_indices>` tags. `max_tokens` is 1024, and the closing tag is the stop sequence.